Sam supports a procurement team whose agent on Claude Managed Agents uses several tools, many of which return links. He wants to decide which tools' links the agent may go on to open.

The beta Agents API handles this with the web fetch URL source tool filter, `BetaManagedAgentsWebFetchURLSourceToolFilterParams`. It sets which tools' results contribute URLs that the `web_fetch` tool may fetch. The value can be the string `"all"` or `"none"`, or an object whose `type` is `"all"`, `"none"`, `"only"` or `"except"`. Since the strings cover just two cases, Sam needs an `"only"` or `"except"` object to single out particular tools.

Responses use the object form. If Sam sends the string `"none"`, his code should expect to read back:

```json
{"type": "none"}
```